**cold-start-interview and teams without a checklist**

The cold-start-interview skill of Anthropic's product-legal plugin (claude-for-legal repository) records a review framework, meaning the categories a legal team checks on each launch, in the team's practice profile. It instructs Claude not to invent a framework the team doesn't use. If the lawyers freestyle every review, Claude should capture exactly that, with wording such as "reviews are ad hoc, no formal checklist." Structure can come afterward, because the plugin's launch-review skill can offer it later.